**Q: Short version please: what research tasks can I do in Claude once the Owkin connector is on?**

Three main ones, all through Owkin's Pathology Explorer agent, which analyzes H&E pathology slides from the TCGA database:

1. Automatic detection of cell types in pathology images.
2. Spatial analysis of tumor micro-environments.
3. Validation of hypotheses with survival analysis run at the cohort level.

You ask Claude in plain language, and the Owkin connector gives it access to the agent's slide-level features. The aim is to make drug discovery and development faster and less risky. Keep in mind that the integration is for Research Use Only.